A pull request for a meal-kit company's label generator adds a loop that resends a failed Claude request three times. The reviewer wonders whether the .NET client already handles temporary failures, which would make the loop redundant.

It does. The Anthropic C# SDK retries certain errors automatically with no configuration, up to two times, which makes three attempts in all. The retried cases are:

- connection errors and timeouts
- 408 Request Timeout
- 409 Conflict
- 429 Too Many Requests
- 5xx server errors

A plain client already has this behavior:

```csharp
using Anthropic;

AnthropicClient client = new();
var message = await client.Messages.Create(parameters);
```

One exception applies to the status list: when a response carries an `x-should-retry` header, the SDK follows that header instead of the status. The label team can drop its loop and set the `MaxRetries` property if two retries is the wrong number.